Eight languages were covered by the reference material that Anthropic packaged for Claude on April 29, 2026, so that it had up-to-date information for building on Claude Managed Agents and the Messages API. The package took the form of an open-source Agent Skill. It could be found in the Anthropic skills repository at https://github.com/anthropics/skills/tree/main/skills/claude-api or bundled with Claude Code, under the name Claude API skill.